# Pairing session: "What network rule? I never made one"

Two engineers are working with the Claude Tag API, which is in beta for Claude Enterprise organizations. A request to add a credential to a Bundle has returned `400`.

**Mara:** The code is `credential_host_restricted`, and the message mentions a "network rule of the organization". Our Bundle has no such thing.

**Tom:** That phrase means a domain entry, a Bundle setting that allows or blocks hosts. It needn't be in our Bundle. An entry in any Bundle counts, including one attached elsewhere, and including an entry that blocks just some methods or paths.

**Mara:** Only for `allowed_hosts`?

**Tom:** The token endpoint too, and holding requests for approval triggers it as well as blocking them.

**Mara:** So I list the Bundles and read each one's domain entries.

**Tom:** Right, looking for a block entry that matches the host. Entries that require approval appear as block entries. If nothing matches, open claude.ai, since the API leaves out Bundles that Claude Tag manages. After that, it's our Anthropic account team.

**Mara:** Found one, a wildcard. Delete it?

**Tom:** First, do we need the host? If not, drop it from the request. If we do, check that lifting the block is safe everywhere that Bundle applies. Then replace the wildcard with just the hosts that must stay blocked. Delete the entry only when none are left, and use claude.ai if the API refuses.

**Mara:** Would this also fix `credential_host_not_allowed`?

**Tom:** No. That `400` is for hosts that no credential can reach, such as Anthropic's own. The fix there is removing the host from `allowed_hosts` or `auth.token_endpoint`.